**Switching from the 5-minute to the 1-hour cache mid-conversation**

Moving a Claude API conversation from the 5-minute prompt cache to the 1-hour duration carries a one-time cost. Anthropic tested this on Claude Fable 5.1, Claude Opus 5.5, Claude Sonnet 5.5 and Claude Haiku 5.5 on the Messages API with no tools. The first 1-hour request that added a turn read nothing and wrote the whole prompt at the 1-hour price. The next 1-hour request read everything. A system prompt cached at 1 hour from the first request was still read.